**Q: I maintain an open-source project, and `/ship` left my edits uncommitted. Is that a bug?**

It's expected. In a public repository, Claude Code's `/ship` command doesn't commit your changes. Commit them yourself, on a branch other than the default branch, before you type `/ship`.

From there, the behavior depends on where you run it. In a terminal, `/ship` pushes the commits on a branch other than the default branch and opens a pull request if none is open. In VS Code and the Desktop app, `/ship` skips its own commit and push for a public repository, so push with `git push -u origin <branch>` and open the pull request on your host before you run it.